`didn't commit or push anything` is wording that Claude Code's `/ship` command, which opens a pull request, can use in VS Code and the Desktop app. Beyond the usual reasons that `/ship` leaves a commit or push to you, the causes in those two places also include sandboxing being turned on and some hooks. When one of those two is the cause, commit on a branch other than the default branch, open the pull request yourself, and then run `/ship` again with the same arguments.